**I've got about 200 lines of loop code around the Claude Messages API: call the model, run tools, append results, repeat. Is there anything hosted that does this for me?**

Yes, Claude Managed Agents, which is in beta. It substitutes managed infrastructure for the agent loop you wrote by hand. The pattern you describe is the one it targets: calling `client.messages.create()` in the Python SDK (`POST /v1/messages` over HTTP) repeatedly, executing the tool calls in your own code, and adding each result to the conversation history. After migrating, most of that loop code goes away. Some client work remains, since any custom tools you define still run on your side. You also keep control of the system prompt, the model and the context you give the agent.